Anthropic's data team, in "How Anthropic enables self-service data analytics with Claude" (June 2026), says that not all of its practices will be appropriate for every data team. It recommends aligning with the organization on five questions: how important a correct answer is today versus in the future, how the complexity of the business will change over time, how technical the intended audience is, how much the company is willing to spend for improved accuracy, and how comfortable it is around access controls and internal data privacy.